**Q: Our `REVIEW.md` for Claude Code's Code Review has become a wall of text, and the security team keeps its own rules file. Can I split things up?**

Yes. The root `REVIEW.md`, which holds your repository's review-only instructions, can pull in other files. Write a line that contains nothing except `@` and the file name:

```markdown
# Review instructions

Report at most five Nits per review.

@review-security.md
@review-api.md
```

Code Review swaps each of those lines for the contents of the named file, so the rules apply as part of `REVIEW.md`. This suits both a file that has grown long and rules that already live elsewhere. Save the included files at the repository root. The swap happens only when Code Review reads `REVIEW.md` from a protected branch.